A Rails app for a dog-walking service shows customers the replies that a Claude Managed Agents (beta) agent writes about their bookings. Following the jump to Ruby SDK v2, which uses Claude API version `2026-10-21`, the check that spots those replies points at a constant Ruby cannot resolve.

Version 2 removes the enum constants of required fields that allow only one value, such as `Anthropic::Beta::Sessions::BetaManagedAgentsTextBlock::Type::TEXT`. Nearly all sit on the `type` of a Managed Agents class under `Anthropic::Beta`. Each removed constant is replaced by its symbol:

```ruby
# Before
event.type == Anthropic::Beta::Sessions::BetaManagedAgentsAgentMessageEvent::Type::AGENT_MESSAGE

# After
event.type == :"agent.message"
```

Optional fields are not part of the removal. The `type` of `Anthropic::Beta::BetaManagedAgentsGlobToolConfigParams` keeps its enum, so references to it can stay.